In the Anthropic CLI, the program name `ant` is followed by three parts in a fixed order:

```
ant <resource>[:<subresource>] <action> [flags]
```

The resource names a Claude API object such as `models` or `messages`. A subresource is optional and is joined to its parent with a colon rather than a space. Next comes the action, a verb like `list`, `create` or `retrieve`, and flags close the line. The shortest form has only a resource and an action:

```sh
ant models list
```